**I heard the AI features in Mintlify run on Claude. Is that right, and where do its answers come from?**

That's right. Claude powers both of them: Mintlify's assistant, which answers readers' questions, and Mintlify's agent, which drafts and updates documentation pages. Mintlify's listing on the Claude Marketplace says the result is that readers get clear answers and a company's docs keep up as its product changes. As for where the content comes from, the same listing states that every answer and every update stays grounded in the customer's own docs and API specs.